Two blanks remain on the form that an escape-room booking startup uses to order certificates from its own PKI: "names covered" and "extended purposes (optional)." The certificate will be the server certificate that the proxy of an MCP tunnel on Claude Platform (research preview) presents during inner TLS, with routes named `rooms` and `puzzles`.

For names, the Subject Alternative Name must include a DNS name matching `<route>.<tunnel-domain>`, where the tunnel domain is the base domain assigned to the tunnel. The developer can list `rooms.<tunnel-domain>` and `puzzles.<tunnel-domain>`, or enter the wildcard `*.<tunnel-domain>`, which covers all routes.

The purposes field corresponds to the `ExtendedKeyUsage` extension. Omitting the extension is allowed. Once it is present, though, it has to include `serverAuth`, so a certificate listing only other purposes does not meet the requirements.